**`Anthropic.Beta.BetaMessageParam` and its three companions**

`Anthropic.Beta.BetaMessageParam` is one of four type names that a TypeScript async tools program adopts when it calls `client.beta.messages.create`. The others are `Anthropic.Beta.BetaToolUnion`, `Anthropic.Beta.BetaToolResultBlockParam` and `Anthropic.Beta.BetaContentBlock`. The Claude TypeScript SDK's beta types support the wait tool and `status`, the field that marks a slow call as running, so the call and the names are all that change. Only a beta feature such as server-side `fallbacks`, sent with its own beta header, calls for the switch.

```typescript
const messages: Anthropic.Beta.BetaMessageParam[] = [
  { role: "user", content: "Run the tests of the api package." },
];
```